Customer inquiry handling, compliance checking and investment research support are three jobs that a financial institution might give to an AI agent. Anthropic's financial services guide to building autonomous AI agents matches all three to the same architecture pattern, one in which the deployment is focused on just one specific use case. That pattern is the single-agent deployment model.